OAuth sign-in sometimes has to travel through a Claude Enterprise MCP tunnel along with the MCP traffic. That happens when the authorization server sits within your own network, and also when it filters by source IP with an allowlist that blocks Anthropic. In either situation, add a route (a name mapped to an internal URL) for the authorization server. Apart from that server, the only targets to route to are MCP servers that require OAuth.